**Listing takes the session ID directly; updating does not**

Java callers of the beta Claude Managed Agents API pass `session.id()` straight to `resources().list(...)`, but the update call for a mounted GitHub repository is shaped differently. There the leading position belongs to the repository's resource ID, while the session is identified through `.sessionId(...)` on a params builder. The builder is `ResourceUpdateParams.builder()`, found in the package `com.anthropic.models.beta.sessions.resources`.

```java
import com.anthropic.models.beta.sessions.resources.ResourceUpdateParams;

var params = ResourceUpdateParams.builder()
    .sessionId(session.id())
    .authorizationToken("ghp_your_new_github_token")
    .build();
client.beta().sessions().resources().update(repoResourceId, params);
```